**`workflowSizeGuideline`**

`workflowSizeGuideline` is a settings key that Claude Code 2.1.219 added so that the Dynamic workflow size guideline can be set from any settings file. The guideline is advisory. While a settings file sets the key, the matching row in `/config` is hidden. In the same release, dynamic workflows began defaulting to the medium guideline, which aims for fewer than 15 agents. Another size, or unrestricted, can be picked under Dynamic workflow size in `/config`.